A programmer has installed a compiler for an old payroll program and assumes that means the code will build. Check 3b of the `modernize-preflight` command in Anthropic's code-modernization plugin tells Claude to prove the toolchain on this code with an escalating smoke test.

Level 1 applies to any stack and syntax-compiles one representative file, with tools such as:

```
cobc -fsyntax-only
javac
gcc -fsyntax-only
```

This catches missing copybooks and includes, dialect flags, and fixed versus free format.

Level 2 applies to any stack with a build system. Claude restores and builds one whole small project the way the system's CI definition says CI does. The reason given is that a one-file compile misses private feeds, code generation, shared props and pinned SDKs, which is where large codebases hide their surprises.